**Pointing Claude Code at a Google Cloud project**

Routing Claude Code (version 2.1.307 or later) through Claude Models on Google Cloud (Anthropic managed) takes three variables in an `env` block. One developer adds them to the user settings file, `~/.claude/settings.json`, without removing what is already there. A team places the identical block in a managed settings file on every developer's machine.

```json
{
  "env": {
    "CLAUDE_CODE_USE_ANTHROPIC_GOOGLE_CLOUD": "1",
    "ANTHROPIC_GOOGLE_CLOUD_PROJECT": "my-project-id",
    "ANTHROPIC_GOOGLE_CLOUD_WORKSPACE_ID": "wrkspc_01AbCdEf23GhIj"
  }
}
```

Substitute your own project ID and workspace ID. The switch that redirects model requests is `CLAUDE_CODE_USE_ANTHROPIC_GOOGLE_CLOUD`.